**Q: Am I right that a note from LSEG's `/research-equity` puts the investment thesis at the top instead of saving it for the end?**

Yes. The output format of the `/research-equity` command, in the LSEG Financial Analytics Plugin from Anthropic's financial-services GitHub repository, instructs Claude to present its work as a structured research note that leads with the investment thesis summary. That summary is short, 1-2 sentences. Detailed supporting sections with tables come after it. The supporting material covers the rest of what the command synthesizes: consensus estimates, historical financials, valuation metrics, price performance and the macro backdrop. A reader therefore meets the thesis first and the data behind it second.